**Q: For Claude Code self-hosted runners, I expected session endings to be either success or failure. Is there a third bucket?**

There is. The runner reports how sessions end in three Prometheus counters, each labeled by `client_platform` (the session's origin):

- `claude_code_self_hosted_runner_sessions_completed_total` counts sessions that ended cleanly. This category is broader than a plain clean exit, so don't read it as only that.
- `claude_code_self_hosted_runner_sessions_failed_total` counts sessions that ended in failure.
- `claude_code_self_hosted_runner_sessions_interrupted_total` counts sessions the runner itself terminated for an operational reason rather than because of a session outcome.

A dashboard that charts only the first two leaves out those runner-initiated terminations. Self-hosted environments are in public beta on Team and Enterprise plans.